**Troubleshooting: a ported agent still checks `stop_reason`**

*Situation.* A Python agent used to call `client.messages.create()` (`POST /v1/messages`) in a loop, execute tool calls itself, and append the results to the conversation history. It is now being moved to Claude Managed Agents (beta), and the developer is looking for somewhere to keep the exit test, `response.stop_reason == "end_turn"`.

*Cause.* That test belongs to the old design, in which your code judged when the work was complete. Managed Agents replaces most of the loop code, including this decision. The session, which is the server-side resource that you exchange events with, reports completion by emitting `session.status_idle` once the agent has nothing more to do.

*Fix.* Drop the `stop_reason` check and watch the event stream. In this Python SDK code, `environment` is an existing environment and `task` is the user's text:

```python
agent = client.beta.agents.create(
    name="Task Runner",
    model="claude-opus-5-6",
    tools=[{"type": "agent_toolset_20260401"}],
)

session = client.beta.sessions.create(
    agent={"type": "agent", "id": agent.id, "version": agent.version},
    environment_id=environment.id,
)

with client.beta.sessions.events.stream(session.id) as stream:
    client.beta.sessions.events.send(
        session.id,
        events=[{"type": "user.message", "content": [{"type": "text", "text": task}]}],
    )
    for event in stream:
        if event.type == "session.status_idle":
            break
```

*Points to confirm.* The session references the agent by both `id` and `version` and receives an `environment_id`. The stream is opened first, and the `user.message` event is sent inside the `with` block. The exit condition compares `event.type` with the exact string `"session.status_idle"`. On Amazon Bedrock, parts of this migration guidance don't apply as written.